**I was thinking of adding the Auxi plugin to Claude and skipping the PowerPoint add-in. The plugin should handle my decks by itself, right?**

For most of its tools, no. The Auxi plugin's listing in the Claude marketplace states the condition directly: "The auxi add-in must be running in PowerPoint for most tools." Adding the plugin gives Claude the auxi connector and a skill for choosing among auxi's tools, but the majority of those tools need the add-in active inside PowerPoint. The wording is "most tools" and not all of them, so the requirement is broad without being stated as universal. To work on a deck with Auxi, plan on having the auxi add-in running in PowerPoint.